To point the Claude API at one particular execution thread in Managed Agents (beta), a request has to say which session to look in and which thread to return. Those two values go into the URL path as strings. For example, a session `sesn_011CZkZAtmR3yMPDzynEDxu7` and a thread `sthr_011CZkZVWa6oJjw1rgXZpnBt` produce this path:

```
/v1/sessions/sesn_011CZkZAtmR3yMPDzynEDxu7/threads/sthr_011CZkZVWa6oJjw1rgXZpnBt
```

In Get Session Thread, these path parameters are named `session_id` and `thread_id`.